Dynamic workflows, the orchestration scripts Claude writes in Claude Code, scale to dozens to hundreds of agents per run. Subagents, the workers Claude spawns, handle a few delegated tasks per turn, and skills operate at that same scale. An agent team consists of a handful of long-running peers under a lead agent. Workflows are included in all paid plans (Pro turns them on in `/config`) and work with Anthropic API access, Amazon Bedrock, Google Cloud's Agent Platform and Microsoft Foundry.